# What Each Role Gets from Supersei CRM: A Comparison

The Supersei CRM connector in the Claude marketplace serves several kinds of Supersei user. Its listing says that Claude signs in using the person's Supersei email and takes on that person's role, so the role sets how much of the workspace is in view.

| Role | What is visible, per the listing |
|---|---|
| Agent | Their own leads |
| Manager | Their team |
| Admin | The organisation |

**Day-to-day selling.** The connector lets Claude handle contact with leads: booking a meeting or moving one, calling from the user's CRM number and recording how the call went, sending a lead an email or a WhatsApp message, and answering in the shared inbox. Claude can also read forecasts, reports and the user's own figures for the day.

**Managers.** Three ready-made reviews are provided for managers: standup, end-of-day and weekly.

**Marketing.** Campaign work follows a sequence. A marketing user can preview an audience, then prepare a campaign for WhatsApp or email as a draft. The launch comes only once the exact count has been confirmed.

**Admins.** Configuration is what the listing offers admins, who can manage pipeline stages, custom fields, scoring rules, roles, users and workspace settings.

The groups differ mainly in what they act on. Selling work is aimed at individual leads and conversations, a manager's reviews follow a standup, end-of-day and weekly rhythm, marketing acts on whole audiences, and an admin shapes the workspace that the others use.